Raj, a mobile developer on Claude Max, hit his plan's limit in the middle of a coding session in his terminal. He remembers the $100 his plan provides each month and expects it to keep the session going.

It won't. The monthly API credits for Max, Ultra, and Team plans are for building your own apps and agents on the Claude Platform, and they don't apply to:

- Interactive Claude Code in the terminal, IDE, desktop, or web
- Extra usage in Claude, Claude Code, or Claude Cowork
- Claude on Amazon Bedrock, Google Cloud Vertex AI, or Microsoft Foundry
- Claude usage in third-party apps that's billed through linked billing

Raj's session falls under the first two items. He can spend the credit on the Claude API calls in the app he's writing, as long as they go through the Claude Platform rather than one of those cloud providers.